Model traffic at Rafael's software company already passes through an internal LLM proxy that talks to Google Cloud. When the request arrives to deploy Claude Desktop on 3P, his first idea is to hand Google Cloud credentials to every laptop so the app can reach Google Cloud's Agent Platform (formerly Vertex AI) directly. That work isn't needed.

An organization that already operates an LLM proxy uses the gateway provider in Claude Desktop on 3P instead of Google Cloud's Agent Platform. The proxy holds the Google Cloud credentials, and the app authenticates only to the proxy. There is no per-device prerequisite, so Rafael has no key file or helper executable to distribute. Per-user identity sits at his gateway, which is where he looks when he wants to attribute usage to individual employees.